**Q: I downloaded the financial model Claude made and opened it in Excel. Is there a way to keep getting help inside the spreadsheet, and is it limited to some enterprise tier?**

Claude for Excel lets you work with Claude directly in the spreadsheet, and it is available on all paid plans. Inside the file, you can get an instant explanation of any formula, test scenarios without breaking dependencies between cells, or trace an error back to its source. Claude also provides cell-level citations for every calculation. The workflow is to have Claude create the model, download the file, open it in Excel, and continue from there with Claude for Excel.